**We have one shared request builder that sets `cache_control` at the top level for every platform. Will it survive being pointed at Claude Fable 5.2 on Bedrock?**

It won't. Top-level `cache_control` is how that builder asks for automatic prompt caching, and although automatic caching is GA on Amazon Bedrock as a platform, Bedrock's `bedrock-runtime` endpoint answers such a request with a 400. Claude Fable 5.2 and Claude Mythos 5.2 are served on Bedrock only through `bedrock-runtime`, so your builder's requests to either model would hit that error. Add a branch for this endpoint that leaves out the top-level `cache_control` and uses explicit cache breakpoints, meaning breakpoints your code places in the prompt itself.